An engineering lead, Aisha, is asked by her team how to begin a refactor that will reach into a dozen files. Several developers are new to Claude Code and are unsure how far to trust an agent with a change that wide.

Her answer is to start in plan mode, the recommended starting point in Claude Code for anything that touches multiple files. Plan is a permission mode in which Claude proposes the work and the developer approves it before anything changes. That order builds trust, because each person reads what Claude intends to do while the code is still intact. A developer presses Shift+Tab until "plan" appears, describes the refactor, and gets a full proposal before one file moves. The other commonly used modes, default and acceptEdits, remain a Shift+Tab away for later tasks.